**Q: We build on Claude Platform through the Claude Console. Can we use the API that checks whether a GitHub plugin marketplace would sync?**

Not from a Claude Platform (Claude Console) organization. That check is the Validate Plugin Marketplace Repository endpoint, `POST /v1/organizations/plugin_marketplaces/validate_repository`, and it belongs to the Plugins API. Only Claude Enterprise organizations have access to the Plugins API.

There is a further exclusion: organizations that have HIPAA readiness enabled can't use the Plugins API, so this endpoint is off the table for them too. To call it, you need a Claude Enterprise organization with HIPAA readiness not enabled.